`default_config` with `defer_loading` set to true, on the Claude API's MCP connector, defers the toolset of an MCP server:

```text
default_config: {defer_loading: true}
```

Anthropic applied this to a public GitHub MCP server on an earlier Claude model, and the run cost dropped while accuracy stayed the same. The setting needs the tool search tool beside it. In runs where the toolset was deferred and the request contained no tool search tool, the server's tools were never called.